An Owner who wants users to choose cost codes from a fixed list selects "Predefined values only" under Allowed values, while "Any value" lets users type their own. Making a value mandatory on new projects means turning on "Required." These options appear after clicking "Create tag" for Claude project tags (beta, Enterprise plans), and the Owner confirms with "Continue." The name deserves care: it's permanent, lowercase, and has no spaces. Names and values are visible organization-wide and shouldn't contain sensitive information.